An operations engineer looks after one shared Linux server that colleagues reach over SSH from Claude Desktop on third-party (3P). Since Claude Desktop 20.3155.0 (19.39161.0 with the Enterprise Admin Console), Claude Code updates plugins installed on such hosts and in WSL. She wants this server frozen and other machines left alone.

The fix belongs on the host itself. She sets `DISABLE_AUTOUPDATER` to `1` in the `env` block of Claude Code's managed settings on that server; the same setting on a user's device wouldn't stop updates there. The server had no managed settings before, so she must also set `parentSettingsBehavior` to `"merge"`. Without it, the new settings replace the policy that Claude Desktop supplies.

```json
{
  "parentSettingsBehavior": "merge",
  "env": { "DISABLE_AUTOUPDATER": "1" }
}
```